An agent loop that reads only the first tool request in a Claude API response can miss work. With a supported model such as `claude-opus-5-5`, one assistant turn may carry two, three or more `tool_use` blocks, each asking the application to run a tool, and the response's `stop_reason` is `tool_use`. The developer did nothing to switch this on, because it happens by default. The behavior is named parallel tool use, and a handler should loop over every `tool_use` block in the turn.